An electronics retailer has a pricing system, but nobody will connect it to the new operator assistant until next month. Its campaign system is already connected, though that workflow is not part of the launch. Sam must decide how both behave meanwhile.

The rules of `/scaffold-commerce-agent` (commerce-builder plugin, `anthropics/commerce-agents`) treat these cases separately. A system that is not yet wired keeps its config switch on, and its flow is not indexed. In a shopping agent, the backend method raises and the executor answers that the tool is temporarily unavailable. In a merchant agent, the method raises `ChangeNotApplicable` naming the system, which is what Sam's pricing methods do.

For a live system whose flow is not indexed, reads call the system, while merchant `stage_*` methods, which stage changes, raise `ChangeNotApplicable`. Campaign data stays readable, but no campaign change gets staged.